**Q: Oops. Claude asked for permission during a scheduled task, I clicked "Allow for all scheduled runs," and now it never asks. Can I take that back?**

Yes. **Allow for all scheduled runs** lets later runs of the scheduled task use that Google Drive tool without asking you, which explains the silence. Undoing it takes three steps:

1. Open the scheduled task.
2. Set it to **Manual**.
3. Remove any approval listed under **Always allowed**.

Do both the mode change and the removal, since the two together undo the approval. The next time Claude asks before a Google Drive change, read the request and select **Allow once**. That approves the single change, and Claude asks again on the next one.